**Our nightly job keeps getting undone by humans. Any built-in fix?** *A script configures Claude Tag every night through the API, and by lunch someone has flipped half of it back in Slack.*

Yes. Claude Tag read-only mode is designed for this situation. It is an organization setting under which claude.ai and Slack refuse most manual changes to Claude Tag, so the values written by your scripts or Terraform configuration are less likely to be reversed. An organization owner turns it on in claude.ai.

Expect "most," not "all": some hand edits remain allowed, such as editing what a Claude Tag Bundle holds (a Bundle gives Claude access to things such as repositories). The Claude Tag API is in beta and available only to Claude Enterprise organizations.